**Catching regulators that are watched but not covered by feeds**

A user might list "EU regulators" on a watchlist while having only `edpb.europa.eu` configured, missing ICO, CNIL and DPC Ireland. In Anthropic's claude-for-legal repository, Claude is instructed to catch such gaps before pulling, by checking the configuration against the catalog `references/source-catalog.md`. The gap is raised a single time atop the digest, with an offer of suggestions and a pointer to `/regulatory-legal:cold-start-interview --redo` or a manual CLAUDE.md edit. A statement such as "skip state AGs for now" is to be respected and recorded in CLAUDE.md. This coverage check is Step 0 of the `reg-feed-watcher` skill.